Cross-SDK design guidance is the set of common patterns that the MCP SDK Working Group recommends for the official Model Context Protocol (MCP) SDKs. It covers five areas: API surface, versioning, deprecation, error handling, and extension packaging. The group adopts the guidance by consensus. It is not binding, however: for the maintainers of an individual SDK it is advisory only. The goal is SDKs that are recognisably similar across languages while staying idiomatic.